Model coverage for streaming refusals on Claude Platform is "all models" in every place where the feature is listed. A streaming refusal is a response that a safety classifier stops mid-stream for a possible policy violation. The coverage is the same in the Messages API, where the status is Available, and in Managed Agents, where the status is Beta on the Claude API and Claude Platform on AWS. Supported models include `claude-opus-5-6`, `claude-sonnet-5-6`, `claude-haiku-5-5` and `claude-fable-5-2`.